**How a 12-minute tool survives a five-minute limit**

Over HTTP, Claude Code by default waits five minutes to hear from an MCP tool, yet a tool installing software on 12 tablets can run for about 12 minutes without being cut off. After each tablet, roughly once a minute, the tool sends a short message and the five-minute wait starts over. The limit being restarted is Claude Code's idle timeout, and the messages that restart it are progress updates. This reset does not carry over to the Claude app, where total call time is capped.